**Platform scope in 2024 Claude releases: the Claude API, Amazon Bedrock and Vertex AI**

Claude models could be reached through more than one service in 2024, and Anthropic's release notes named the services that a change covered. A developer who worked on one of them had to check that list before relying on an announcement.

Two releases in late spring named three services together: the Claude API, Amazon Bedrock and Vertex AI. The first came on May 30, 2024, when tool use left beta on all three. A beta header is a request header that opts a call into a feature still in beta, and from that date tool use needed none. The second came three weeks later, on June 20, 2024, when Claude Sonnet 3.5 became available across the same three services. The note of that day introduced it as "our most intelligent model yet," a description that belongs to its date.

Prompt caching makes a useful contrast. The feature caches a prompt so that later requests can reuse it. Its announcement of August 14, 2024 named one service, the Claude API, and labeled the feature a beta. The stated benefit was a cut in latency of up to 80 percent and a cut in costs of up to 90 percent. Both figures were upper limits.

Consider a company with one application on Amazon Bedrock and another on the Claude API at the end of August 2024. The May and June notes covered both applications, so each could use Claude Sonnet 3.5, and each had tool use out of beta. The August 14 note addressed the Claude API application and said nothing about Amazon Bedrock or Vertex AI.